One credential for the whole job sounds tidy to a developer at a dental supplies distributor. Her tool first looks up every claude.ai project and then labels each one by sales region, and she plans to give a single key both powers.

The lookup would use List projects in the Compliance API, which needs that API turned on and the `read:compliance_user_data` scope. That scope reaches far beyond project IDs: a key that holds it can read every chat, file, and project in the organization.

She should use two keys. One carries `read:compliance_user_data` and does the lookup, reading each project's `id`. The other is the Admin API key that sets project tags through the project tag endpoints, which are in beta under the header `ce-project-tags-2026-10-09`. The compliance scope stays off that second key.